Before approving any new tool for her team, an IT administrator at a logistics firm writes down what it contains and which outside address it talks to. A developer has asked her to approve a security plugin for Claude, so she needs that inventory.

For the Arcjet plugin in the Claude marketplace, the listing's "What's included" area gives the answer. It has an Arcjet connector, which connects to api.arcjet.com. It has skills, among them `arcjet`, `integrate-arcjet-guard-agent-framework-go` and `integrate-arcjet-guard-claude-agent-sdk-py`, plus three marked deprecated: `add-ai-protection`, `add-guard-protection` and `add-request-protection`. It also has a component named `security-analyst`, which monitors traffic, investigates threats, manages remote rules and provides security recommendations. On her form she records api.arcjet.com as the address that the connector reaches.